A developer who wants background on the watermark that text from supported Claude models carries can read Anthropic's news post "How Claude's text watermark works." To find out whether a particular Claude model or platform is covered, the place to look is different: coverage is listed in Anthropic's support article titled "How Claude marks AI-generated content." One resource explains the text watermark, and the other states where it applies.